Elena runs a gardening advice site and wants a sidebar listing the pages Claude looked at, with their age where known. Her freelancer's loop works most days, then occasionally crashes because the results are not a list.

In a Claude Messages API response, the web search tool's output arrives as a `web_search_tool_result` block with a `caller`, a `tool_use_id` and a `content` field that takes one of two shapes. On success it is an array of `web_search_result` items, each with `url`, `title`, `encrypted_content` and a `page_age` that may be null. Otherwise it is a single `web_search_tool_result_error` object carrying an `error_code`.

The loop must check the shape first. In Python, for a parsed block:

```python
content = block["content"]
if isinstance(content, list):
    for r in content:
        print(r["title"], r["url"], r["page_age"] or "")
else:
    print("Search failed:", content["error_code"])
```